**I've been calling the Claude Tag API directly for a while. Can I paste my `guest_policy` object straight into the Terraform config?**

Don't copy it as is. Claude Tag settings that are objects in the API, with `guest_policy` as one example, take a different form in the Anthropic Terraform provider.

Look up the Terraform form before you write it. The Terraform Registry entry for the `anthropics/anthropic` provider lists each resource's arguments and attributes, at https://registry.terraform.io/providers/anthropics/anthropic/latest/docs. Check the page for the resource you're writing, such as `anthropic_beta_claude_tag_slack_channel` or `anthropic_beta_claude_tag_slack_workspace`, and repeat the check for any other setting that you send as an object. As with direct calls, this is the beta Claude Tag API for Claude Enterprise organizations.